Should a cost review come first? The developer of an ad-copy drafting agent on Sonnet 5.5 has lost reasoning mid-conversation and has also been meaning to run `/claude-api cost-optimize`, so she assumes it must precede any fix.

It does not. In the `/claude-api` skill, `cost-optimize` is a sibling of `preserved-thinking-migration`, not a prerequisite. The latter deals with preserved thinking, the check on Sonnet 5.5 that replayed `thinking` blocks match the conversation in their `signature`.

The two overlap because most edits that invalidate thinking also restart the prompt cache. A prefix edit, meaning a change to content already sent, that turns up in the `cost-optimize` audit for mid-task cache-breakers is the same finding as a preserved-thinking break. A thinking fix usually shows up in its cache-hit numbers too, so she can start with either.